**Recipe: watch Claude fill in a tool call from a Ruby debugging script**

*Goal.* While tuning a library-catalog search tool, you want to see the tool input as Claude produces it, then see the parsed result and the final output token count.

*You need.* The Anthropic Ruby SDK, a `client` for the Claude API, and your tool definitions in a variable, called `catalog_tools` here.

```ruby
stream = client.messages.stream(
  model: :"claude-opus-5-6",
  max_tokens: 64000,
  tools: catalog_tools,
  messages: [{ role: "user", content: "Find books about lighthouses" }]
)

stream.each do |event|
  print(event.partial_json) if event.is_a?(Anthropic::Streaming::InputJsonEvent)
end

message = stream.accumulated_message
message.content.each { |block| puts block.input if block.type == :tool_use }
puts message.usage.output_tokens
```

*Step 1: open a new stream with `tools:`.* The event loop runs on this new stream before anything else reads it.

*Step 2: filter the events.* `stream.each` yields the raw events along with the SDK's helper events. The `is_a?` check keeps only `Anthropic::Streaming::InputJsonEvent` objects, and each one's `partial_json` is a fragment of the tool input.

*Step 3: collect the finished message.* `stream.accumulated_message` waits until the stream has ended. The message that it returns has the content blocks in `content` and the final usage in `usage`.

*Step 4: print the parsed input.* Blocks of type `:tool_use` carry it in `block.input`. Both views, the fragments and the parsed input, come from the same stream.

*Variation.* If the request also needs beta features, open the stream with `client.beta.messages.stream(..., betas: [...])` in place of `client.messages.stream`. That method offers the same helpers.